**When `CLAUDE_CODE_SCROLL_SPEED` has no effect**

A scroll multiplier that feels right in one terminal emulator would carry the view too far in a terminal that emits scroll events at a much higher rate. To avoid that overshoot, Claude Code's fullscreen rendering (research preview) disregards the `CLAUDE_CODE_SCROLL_SPEED` environment variable in one such environment and substitutes dedicated scroll handling. That environment is the JetBrains IDE terminal, where the `/scroll-speed` command is unavailable as well.